**New to this, so bear with me. Can't I just put my Zoom client secret in my mobile app's code? It gets compiled, so nobody sees it, right?**

No. The PKCE guide in the Zoom plugin (anthropics/knowledge-work-plugins) marks this pattern as insecure for both mobile and single-page app code, because anyone can decompile or inspect the app and find the value:

```javascript
// ❌ INSECURE: Client secret embedded in mobile/SPA code
const CLIENT_SECRET = "abc123"; // Anyone can decompile/inspect and find this!
```

The guide lays out what an attacker can do next: extract `CLIENT_SECRET` from the app, intercept the authorization code, and then exchange that code for tokens using the stolen secret. This is why it requires PKCE (Proof Key for Code Exchange) for such public clients.